**Which hosts does the Claude Enterprise MCP tunnel client talk to while it's running? Writing egress rules.**

Two hostnames, both on TCP port 443: `elm.relay.anthropic.com` and `maple.relay.anthropic.com`. The component that opens these connections is `tunnel-client`, the tunnel client in the Claude Enterprise MCP tunnel stack. It uses them at runtime, and they are long-lived outbound connections, so plan for sessions that stay open instead of short request-and-response exchanges. Don't confuse these with `api.anthropic.com`, which is the destination of the `setup` component during runs with a setup token. An egress rule for the tunnel client's runtime traffic should name the two relay hostnames on 443 TCP.